`client.beta.sessions.list()` lists Claude Managed Agents (beta) sessions and can be called with no arguments in Anthropic's Python SDK. Its single-session counterpart, `client.beta.sessions.retrieve(session_id=...)`, takes one ID of the form `sesn_...` and returns a session object. Two fields exposed on that object are `status` and `usage`.

```python
sessions = client.beta.sessions.list()

session = client.beta.sessions.retrieve(session_id="sesn_011CZxAbc123Def456")
print(session.status, session.usage)
```